**The gap after attaching a key to a busy workspace**

On Monday morning, a developer attaches the company's encryption key to the workspace behind a live pet-grooming scheduler. Requests keep arriving all day, and he assumes Monday afternoon's data is already covered by the new key.

That assumption may be wrong. With customer-managed encryption keys (CMEK) on Claude Platform and Claude Platform on AWS, a key attached to a workspace in use can take up to a day to take effect. Whatever is written during the wait stays under Anthropic's key, and existing data isn't re-encrypted once the customer's key is active. To avoid the gap, Anthropic recommends a new workspace: a key attached before a workspace's first request takes effect with that request. He could attach the key to a new workspace and then send the scheduler's traffic there.